How quickly an Anthropic organization can increase its token usage on one model is restricted on Claude Models on Google Cloud (Anthropic managed). The caps on that growth are called ramp limits, and they exist in addition to rate limits. The party in charge of the offering's rate limits is Anthropic, which runs the API that the Google Cloud project calls.